Property order, meaning the sequence of an object's properties, is a topic within the schema rules for Claude's structured outputs. Structured outputs is a stable Claude Platform feature: the request carries a JSON schema in `output_config.format`, and Claude answers with JSON that follows it. In a contact-extraction schema, the properties might be `name`, `email`, `plan_interest` and `demo_requested`, and questions about the order of such fields fall under this topic. The same rules also address supported JSON Schema features, complexity limits and schema compilation.